**Reviewing a PR: on model change, it drops every content block whose type is `thinking`. Approve?**

Request changes. A filter such as `type == "thinking"` that runs when a conversation moves between Claude models is a known cause of preserved-thinking breaks, and the rule is never to strip thinking on a model switch.

The filter also solves a problem that the API already handles. Each replayed block goes through a model check, and a block that the current model cannot read is dropped without rejecting the request. Stripping on your side turns a routing event into an alteration of the history. Tests may miss it, too: when the strip happens on a downgrade, the edit is reported only on the next Claude Fable 5.1 turn.